Say your forward proxy listens at 10.20.0.15 on port 3128, and you are installing a Claude Enterprise MCP tunnel with Helm. Without the chart's egress policy, add no `networkPolicy` block to the forward proxy values. With the policy turned on, it has to be told the proxy's IP ranges and port. Those go in the `anthropic` key under `networkPolicy.egress`:

```yaml
anthropic: {port: 3128, cidrs: [10.20.0.15/32]}
```